On a Tuesday morning, an on-call engineer named Rosa finds that several stored conversations from her insurance firm's claims assistant have missing stretches. No user complained, and every chat finished normally.

The assistant is built on the Claude Agent SDK for Python and mirrors its transcripts to an external backend through a `SessionStore` adapter. The adapter's `append()` method writes the transcript data. When `append()` fails, the failure is logged and a `MirrorErrorMessage` is emitted, but the conversation is never blocked. Users keep chatting while the mirrored copy silently misses entries.

This holds for all the reference adapters: S3, Redis and Postgres. The fix on Rosa's side is monitoring. Her production setup should watch for `MirrorErrorMessage`, along with the logged failures, so that a gap in the mirror gets noticed when it happens.